**Briefing: the Alpic listing in the Claude marketplace**

Alpic is one of the listings in the Claude marketplace, found at claude.com/marketplace/plugins/alpic. Its one-line description reads: "Manage your MCP Servers and MCP Apps hosted on Alpic". MCP stands for Model Context Protocol, and Alpic (Alpic.ai) is the service that hosts the servers and apps in question.

*What it is for.* The listing names three activities. A user can manage their projects, debug deployments, and check analytics.

*What it covers.* Those activities apply to any MCP server and any MCP App that the user hosts with Alpic.ai. Hosting on Alpic is the condition attached to the whole description, so the intended user is someone whose MCP server or MCP App is hosted there.

*What it provides.* Five tools come with the Alpic listing:

- `deployment-logs`
- `get-analytics`
- `list-projects`
- `list-teams`
- `show-analytics`

Two of the five names refer to analytics (`get-analytics` and `show-analytics`), two begin with `list-` (`list-projects` and `list-teams`), and the remaining one refers to deployments (`deployment-logs`). The listing gives these tools by name only, without describing their inputs or outputs.

*How it is added.* The listing page carries an "Add to Claude" link, which opens in a new tab.